The permitted fallback models of Claude Opus 5.6 form a list of exactly three: `claude-opus-5-5`, `claude-opus-5`, and `claude-opus-4-8`. They are the models on which a Messages API request can be retried after the safety classifiers of Claude Opus 5.6 refuse it. Two approaches perform that retry. Server-side fallback is in beta and works on supported platforms. Client-side fallback runs in your application, either through the SDK middleware or through retry code that you write. Fallback credit, also in beta, applies to the same three permitted models.